**I run my own loop around `client.beta.messages.tool_runner()` and rebuild `messages` each turn, keeping only the text. Is that still fine with server-side compaction in the `anthropic` Python SDK 1.x?**

No. With server-side compaction (the `compact_20260112` edit in `context_management`, enabled by the `compact-2026-01-12` beta), a message's content can include compaction blocks. A loop that rebuilds `messages` itself must append the full `message.content`, with those blocks included. Keeping only the text would drop them.

Review this when you migrate from the client-side `compaction_control` argument, which 1.x removed from the tool runner. Find the place where your loop adds Claude's reply to the history, remove any filtering of the content there, and append `message.content` whole. The requirement concerns loops that assemble `messages` on their own.